**Q: After paying through the AUTONOMAD link, the booking lands in Apple Wallet, right? And how long is the wait?**

Yes, that matches what AUTONOMAD says in its Claude marketplace listing. The travel plugin has Claude hand you a single link for the flights, hotels and tours you chose, and the listing describes the resulting booking as "confirmed in seconds and saved to Apple Wallet." So by AUTONOMAD's account, confirmation comes within seconds of the single payment, and Apple Wallet is where the booking is saved.